**Comparison: Four Ways the LaunchDarkly Plugin Deals with Measurement**

Several capabilities of the LaunchDarkly plugin for Claude involve measuring or monitoring, and each answers a different question.

| Capability | Subject | What it does |
|---|---|---|
| Metrics skills | An experiment or rollout | They help choose the right metric, create it, and add the `track()` call to the code. |
| `built-in-metrics` skill | Configs, which the plugin lets Claude create and update for a user's agents | It instruments an existing codebase so that LaunchDarkly records config metrics. |
| Online evals (AgentControl skills) | Quality in production | Claude adds evals with custom LLM-as-a-judge evaluators. |
| `alert-investigation` skill | An observability alert | It investigates an alert that is firing or recently fired. |

The first two rows both involve changes to code, but they start from different points. With the metrics skills, the metric has to be selected and created for a given experiment or rollout, and the skills help with that choice. With `built-in-metrics`, the goal is to have LaunchDarkly record config metrics such as duration, tokens, success/error, and tool calls.

Online evals address quality. An LLM-as-a-judge evaluator uses a language model as the judge, and the plugin's AgentControl skills add custom ones so that users can watch quality in production.

The `alert-investigation` skill differs from the others because it responds to something that has already happened. It finds the firing, replays the value that the alert evaluated, and decides whether the alert is chronic noise or a new problem.